The Models API on Claude Platform exposes web search support per model in the field `capabilities.server_tools.web_search.supported`. Reading that value shows whether a given Claude model accepts the web search tool, which supplies real-time web content with cited sources. The check can be made before any request containing the tool is sent, so code can decide whether to add a `web_search` entry to `tools` for that model.